A stuck autoscaler, caused by cloud API errors and fixed by a restart plus a new retry, is the story of a fictional incident that Anthropic's oncall-kit repository on GitHub keeps as a test fixture. Dated 2026-06-12, the invented thread runs through five stages: a `runner-capacity` alert, an investigation by Priya Shah, the root cause, the fix, and a resolution when metrics are back to baseline at +24m. The investigation covers per-pool `runner.available`, autoscaler logs, node image and driver versions, and one read-only command:

```
kubectl get nodes | grep NotReady
```

No real outage is described; the file, `test-fixtures/corpus/threads/INC-2026.md`, is labeled "FICTIONAL — test fixture" in its title.